**An outside consultant offered to diagnose our slow Claude API agent if we export the logs. No repo access needed, they say. Realistic?**

They would get a partial picture. Timing logs are good, unbilled evidence, but a full latency profile also needs structural facts that no log shows, and the code is the only place those facts appear.

Two parts of the codebase matter. The request-building code reveals what each call sends and whether it is cached. The agent loop, which is the code that calls the model repeatedly and does work between calls, reveals how a task is organized and what happens in the gaps. Reading either one costs nothing in API charges, so have someone review them alongside the exported logs.